**Q: We assumed the self-hosted Claude Managed Agents server handles HTTPS by itself. True? And how would I confirm it from outside our Kubernetes cluster?**

Not true. The server speaks plain HTTP on port 8400, and your applications send the server API key with their requests. TLS has to come from a load balancer or ingress that you place in front of the `cma-server` Service and that terminates TLS there. Have it running before any client outside the cluster connects.

Once it's up, test from a machine outside the cluster, substituting your own host:

```bash
curl -s https://<host>/cma-server/healthz
```

A working setup returns `{"status":"ok"}`.